Spam led the Model Context Protocol (MCP) project to stop accepting one kind of post on GitHub. A person who wants to ask how to use MCP, as opposed to reporting a bug, a typo or unclear text, is asked to keep that question out of the repositories. The MCP project calls these usage questions, and its repositories no longer take them.